**Q: Strongest way to restrict which agents get through the Claude Tag gateway sample?**

Pin the exact agent subjects, when your use case allows it. A subject is the token value that identifies one agent, in the form `wimse://identity.anthropic.com/org/<YOUR_ORG_ID>/agent/<AGENT_ID>`. In the Claude Tag custom gateway sample (anthropics/claude-tag-wif-gateway-sample), pinning is both the default and the strongest subject check: you put exact-match entries in `config.yaml` under `principals`.

Add only subjects that start with your organization's Subject prefix, which the **Connect a gateway** dialog in Claude Tag admin settings displays. Pinning carries one maintenance cost. A pinned entry must be updated when its channel is recreated, because the recreated channel gets a new agent with a new subject.